Anthropic's Claude for commerce page makes one claim for each of its two agent types. With customer-facing consumer agents, it says, shoppers get help finding, comparing, and deciding inside a company's app, then check out without going to a marketplace or third-party assistant, so the company keeps its customer relationships. For internal merchant agents, it says one agent covers ground that used to take a few operators, such as catching price drift, keeping the catalog current, or drafting promotions.